**Keeping a cleanup script from destroying other people's plugins**

A publishing pipeline that prunes plugins in a Claude Enterprise organization can permanently erase work it never made. The Plugins API lists what members and administrators create in claude.ai, and a pipeline's own plugin may hold versions uploaded by others. A script should delete a plugin as its own only when the plugin and each of its versions, across every page of the version list, trace to an `api_actor` whose `api_key_id` belongs to the pipeline. One mismatch or `null` means no automatic delete. The field to inspect on both objects is `created_by`.